A university teaching assistant keeps a course repository with mixed contents: student exercises ending in `.kt`, a few helper files ending in `.kts`, and assorted notes. She wonders which of these files would get language support when she works on them in Claude Code.

The kotlin-lsp plugin, a Kotlin language server plugin for Claude Code from Anthropic's claude-plugins-official repository, lists two supported file extensions: `.kt` and `.kts`. Both her exercises and her helper files therefore fall within what the plugin supports. No other extension appears on its list.

Having the right extension is only part of the setup. Claude Code can use go-to-definition, find references, hover information, and diagnostics in Kotlin files when the plugin is enabled and `kotlin-lsp` is on her `PATH`.